The finance lead at a small software company tracks Claude API spending in a spreadsheet that an engineer fills in by hand. He asks whether Anthropic offers a built-in view, and since when.

Anthropic's Developer Console has tabs for this. A reference answer in the evaluation set of the July 2024 Claude Cookbook guide "Retrieval augmented generation" gave June 27, 2024 as the release date of three tabs: Usage, Cost and Rate Limits. Together they covered API usage, billing details and rate limits. A reference answer is the known correct reply against which that guide grades generated answers, so it reflects the product at that time. Going by that description, the finance lead would open the Usage tab for API usage, the Cost tab for billing details and the Rate Limits tab for limits.